Another team at your company may have linked a cloud account or project to its own organization before you tried to link it to yours. In that case your attempt is refused, because the existing link to a different organization blocks it. The refusal comes from the Verification Portal, a place to link the AWS accounts and Google Cloud projects that send user profile IDs with Claude requests on Amazon Bedrock or Claude Models on Google Cloud (Google managed). Your Anthropic account team has to move the existing link.